In a Python application built on Claude Fable 5.1, the line that selects the model looks like this:

```python
model = "claude-fable-5-1"
```

To send Claude API requests to Claude Fable 5.2 instead, rewrite it:

```python
model = "claude-fable-5-2"
```

The new ID is only the first migration step, since four changes from Claude Fable 5.1 can break existing code. Wherever the old ID selects the model being upgraded, its replacement is `claude-fable-5-2`.